A studio running a text adventure game keeps sessions alive for hours, and its engineers wrote their own code to shorten the conversation history when it grows too long. They ship on Microsoft Foundry and are weighing a second deployment on Google Cloud Vertex AI. Before retiring the home-made code, they want to know whether Claude's built-in context features exist on both.

Two features are candidates: compaction and context editing. Each is in beta on all five Claude platforms, namely the first-party Claude API, Claude Platform on AWS, Amazon Bedrock, Vertex AI and Microsoft Foundry. Neither is generally available anywhere, so the studio would adopt a beta on both clouds.

Amazon Bedrock would need a closer look by model. Claude Fable 5.2 and Claude Mythos 5.2 are not listed on Bedrock for on-demand, background or keep-tail compaction, so those variants should not be counted on there.